The owner of a duplex is thinking about renting out one unit and wants an outside estimate of both the property's value and the rent it might bring. Zillow calls its estimates Zestimates, and the Zillow plugin for Claude, listed in the Claude marketplace, has four tools named for them: `get_zestimate`, `get_rent_zestimate`, `get_zestimate_history` and `get_zestimate_info`. For this owner, `get_zestimate` is the tool named for a Zestimate, which the listing describes as a home value estimate, and `get_rent_zestimate` is the one named for rent. The other two, `get_zestimate_history` and `get_zestimate_info`, are named for a Zestimate's history and for information about it. These four are among the plugin's nine tools.